How much usage and cost falls under one cost code, counting work done inside projects as well as chats and sessions outside them? Eligible Claude Enterprise organizations could answer that from December 16, 2026 by reporting on a tag such as the cost code. The capability was a beta addition to the Usage and Cost Analytics API.